**Letting running browser calls finish before shutdown**

Browser toolset calls may still be in flight when a driver shuts down, and the backend should stay open until they end. In the Anthropic Python SDK, the waiting is done by the base class `BetaAbstractBrowserToolset20260801`, so the order of the two steps in your driver matters: wait first, then release the backend.

```py
class MyBrowser(BetaAbstractBrowserToolset20260801):
    def close(self) -> None:
        super().close()
        self.backend.close()
```

The line that performs the wait is `super().close()`, and `self.backend` stands for your DevTools client or hosted browser API.